How often should old captures be thrown away? A developer at a car-wash franchise asks this while tuning an agent that updates membership plans through Claude's computer use tool, on a model without preserved thinking, where pruning (removing older screenshots) is the recommended approach.

The answer is in batches. Taking out one screenshot each turn invalidates the prompt cache each turn, so it is better to remove several at once. A reasonable default is to prune every 25 turns and keep the last three screenshots.

One case calls for a shorter interval. A Claude API request with more than 20 images applies a stricter limit to each image's width and height. Screenshots of 1920x1080 or smaller fit it. If his exceed that limit, he prunes often enough to stay at 20 images or fewer. On a model with preserved thinking, pruning also requires dropping the thinking it invalidates.